`workspace_member_spend_limit_created` is an activity type returned by Anthropic's Compliance API endpoint `GET /v1/compliance/activities`. It records the creation of a Claude Code spend limit, which can be either per-member or the workspace default. The optional `account_id` field holds the tagged ID of the user whom the limit covers. For a workspace-wide default, `account_id` is null. The response schema names the object `WorkspaceMemberSpendLimitCreated`.